The review UI and evaluation harness that Anthropic's forward deployed engineers usually recommend work as a pair. The simple review UI lets subject matter experts (SMEs) give feedback on an agent's output without touching code. Behind it, the harness uses one command to run every test case through the agent, grade the results and report a score, so each round of feedback can be compared with the last. An agent converts the SME feedback into proposed prompt or skill changes, which an engineer reviews, and every correction is added as a new eval case.